Two separate clocks apply to a statement submitted to the Snowflake SQL API v2. The POST blocks for a fixed period of roughly 45 seconds and then falls back to `202`. Independently, execution has a limit in seconds, and a statement that runs past it is cancelled with `408`. That limit is 604800 seconds at most (requested with `0`) and follows the account's `STATEMENT_TIMEOUT_IN_SECONDS` by default. The snowflake-api skill in Anthropic's claude-tag-plugins repository identifies the request field controlling it as `timeout`.